The `state` field of a Claude API organization webhook endpoint tells whether deliveries are sent to that endpoint. Its type is `BetaOrganizationWebhookEndpointState`, which has exactly two values: `"enabled"` and `"disabled"`. The field appears in the object returned by `POST /v1/organizations/webhooks`, the beta operation that creates these organization-owned endpoints and requires the header `anthropic-beta: webhooks-2026-10-07`.